Suppose a cloud session running on your own infrastructure includes both `acme/api` and, after it, `Acme/API`. The Claude Code self-hosted runner keeps them apart: the first lands in `acme-api` and the second in `Acme-API-2`, because no two repositories in one session can share a folder, and a difference in case alone doesn't change that. Folder names follow the pattern `<repo-owner>-<repo>`. The runner's `checkout` hook, which replaces the built-in clone, finds that folder at the end of `CLAUDE_RUNNER_CHECKOUT_PATH`. Self-hosted environments are a public beta for Team and Enterprise plans.